# Full, Partial and No Connections: How growth-pulse Compares

Anthropic's growth-pulse skill, part of the Small Business plugin, reports on whether a company's growth engine is working. The amount of connected data varies by owner, while the structure of the report stays fixed.

**What holds in every case.** The output is a one-page answer whose deliverable is the story. The skill explains that owners report collecting figures from three dashboards and hunting for the story on their own, so it does not count dashboards as the result. Behind the story sit five views, each assigned a status from the cutoffs in `reference/thresholds.md`:

- Channel trend shows revenue by channel against last period, plus the same period last year where that is available.
- Funnel conversion tracks leads in, qualified, opportunities and won, along with step-to-step rates and the largest drop-off.
- Campaign return weighs spend against attributed revenue per campaign and gives cost per lead.
- Product performance ranks the top three and bottom three by revenue and by growth rate.
- Customer sentiment gathers recent review scores, review themes, disputes and churn signals.

**What changes with the data.**

| Situation | What the skill tells Claude to do |
|---|---|
| Data exists for all five views | Compute each one and give it a status |
| A view has no data | Mark it "n/a" and name it in the appendix |
| No connectors at all | State this plainly, ask for exports, and build the same pulse from files |

The last row is a supported path and not a failure. Example files for it are a CRM deal export, a sales report and an ads performance CSV, and Claude is told not to stall while the tools are missing.